# Converting a low-latency Claude request for batch use

A request built for live chat may stream its output and use Fast mode to tune synchronous latency. Neither carries over to asynchronous work, where latency tuning doesn't apply and output arrives as one file instead of a stream. Before submitting such a request to the Message Batches API, remove `speed` and `stream: true`; leaving either one in produces a validation error.